**Our Claude Opus 5.5 requests send `speed: "fast"`. Can I leave that in everywhere when moving to Claude Fable 5.2?**

Not everywhere. That setting turns on fast mode, and what to do with it depends on where the request runs:

- For Messages API requests on a platform or hosting option that lists fast mode for the model you move to, keep `speed: "fast"` and re-baseline cost against fast mode prices. The Claude API is one such platform for Claude Fable 5.2.
- On any other platform or hosting option, remove it.
- In Claude Managed Agents, remove it.
- Claude in Microsoft Foundry is the exception: remove `speed: "fast"` and send requests to a `claude-fable-5-2-fast` deployment. Fast mode there covers deployments hosted on Anthropic.